**Added a skill to my Claude Code plugin, session doesn't see it. Do I have to restart?**

Not necessarily. Claude Code loads a newly added plugin component, whether it is a skill, a hook, an agent or another type, once you do one of two things: run `/reload-plugins` inside the session that is already running, or start a new session.

If you want to check the component's file before Claude Code loads it, open your shell, change to the plugin directory and run:

```bash
claude plugin validate .
```

The two commands run in different places. `/reload-plugins` is typed in the Claude Code session, while `claude plugin validate .` is a shell command, and the `.` refers to the plugin directory you are standing in.